More than 100 SDK methods are available to a web app running in Zoom's embedded browser, by the count given in the `zoom-apps-sdk` skill of the partner-built Zoom plugin in Anthropic's knowledge-work-plugins repository, which labels its API reference "100+ SDK methods". These are JavaScript APIs for apps that run inside the Zoom client. They come from the Zoom Apps SDK, whose npm package is `@zoom/appssdk`.